# Questions and Answers About Claude at Work

**What became of Claude Cowork?**
It has been integrated with chat inside Claude.ai. Anthropic says existing chats, projects, artifacts, connectors and skills stay where users left them.

**Which jobs does Anthropic suggest handing over?**
Its Claude product overview spans routine work, like updating metrics and consolidating feedback or data, and large projects like audits. It also names drafting and editing, writing briefs from meeting notes or account records, reconciling disparate data into a spreadsheet or dashboard, and assembling information into slides and presentations. Coding is directed to Claude Code.

**Does Claude run only in its own app?**
No. Beyond web, desktop and mobile, it works in Chrome as Claude in Chrome, in Microsoft 365 apps as Claude for Microsoft 365, and in Slack as Claude Tag.

**Can anyone use Claude Tag?**
Claude Tag, which lets people tag Claude in Slack to get things done, is available on Team and Enterprise plans.

**What can admins on those plans control?**
They can set access by team, manage spend limits and govern tool permissions by department. Activity streams to the organization's SIEM (its security information and event management system) through OpenTelemetry.

**What has a customer reported?**
Sarah Caruthers, a Senior Customer Success Manager at HubSpot, gave Claude a call transcript and a couple of knowledge-based articles. She said the first output felt like her own voice and like working with a strategic partner. For a hospitality business struggling with revenue, she said, Claude used historical reporting to show which weekends performed best and which lagged, something far beyond her typical CSM role.